**Does a Markdown changelog have to be converted to something else before Claude can use it through the API?**

No conversion is needed, as a .md file is plain text already. You can read it and place the contents directly in your message, or upload it once through the Claude Files API and reuse its ID. For the upload, state the content type explicitly as `text/plain`. That is the MIME type that corresponds to the `document` content block for plain text. In the Python SDK it goes third in the file tuple:

```python
uploaded = client.files.upload(
    file=("changelog.md", open("/path/to/changelog.md", "rb"), "text/plain"),
)
file_id = uploaded.id
```

Then reference `file_id` from a `document` block in a Messages request.